A freelance programmer maintains a language-exchange app that passes short vocabulary prompts between participants in Zoom Video SDK sessions on Windows. Some prompts arrive with mangled characters, and his code mixes narrow and wide strings in different places.

The prompts go over the command channel, the SDK's means of exchanging custom data between participants. According to the Windows command channel example in the partner-built Zoom plugin, found in Anthropic's knowledge-work-plugins repository, Unicode issues on this channel come from an encoding mismatch. The fix is to use `std::wstring` consistently, including wide string literals, which carry an `L` prefix:

```cpp
m_cmdChannel->sendCommand(user, L"message");  // Wide string literal
```

Here `m_cmdChannel` is the `IZoomVideoSDKCmdChannel` pointer and `user` is the recipient. The example's `CommandHandler` wrapper class follows the same rule: its send methods take `const std::wstring&`, and it copies each received command into a `std::wstring`.